`"enabled": false`, placed in an agent's entry for a web tool, is one of two fixes in self-hosted Claude Managed Agents when a `400` message ends with a phrase like `web_search is turned off`. That ending means the server has web tools off, and the alternative fix is to turn them on. A different ending needs a different response: when the message names a domain that isn't allowed or a maximum content size, the agent goes beyond the server's limits on what agents can read, so update the agent to fit inside them.